If a skill or connector that you added through Cowork also shows up in chat and in Claude Code, the reason is where the install is stored. Cowork saves the package to your account, which makes the skills and connectors inside it available on those two other surfaces as well. The package that carries them this way is a Cowork plugin.